How urgent a support ticket is, what type of customer sent it, which SLA (service level agreement) applies and what language it is written in might all affect its destination and its priority. A developer who classifies tickets with Claude only by user intent, the customer's purpose in writing, would leave these factors out. They are the other routing criteria to consider when building an automated routing system with Claude.